Registration time is the point at which Model Context Protocol (MCP) tool names could be validated, if the MCP core library were updated to enforce the naming rules. Alongside that check, existing tools could supply aliases for their new conforming names, and deprecated formats would draw warnings. This approach is the reference implementation suggested in SEP-986, the tool name format proposal created on 2025-07-16, which is kept as a historical record and omits later protocol changes.